doc-extract is a skill in Anthropic's Claude for Healthcare plugin, published in the GitHub repository anthropics/healthcare. It extracts plain text from a document file and accepts PDF, DOCX, XLSX, PPTX, RTF, and plain text, markdown or HTML. Its description says to use it when a binary document needs to be turned into text, and gives two examples: a contract PDF, and an attachment on an EHR (electronic health record) DocumentReference. The plugin as a whole is labeled experimental and is not validated for clinical use.